Stage lighting at a regional theater is driven by custom software, and its author wants Claude to suggest cue changes during rehearsals. She insists that her own program decides when any light actually moves and which earlier exchanges Claude gets to see.

The Messages API on Claude Platform matches that wish. It is direct access to Claude models, best for single-turn responses and low-level control. The control comes with three duties. She writes the tool loop, so her code runs each tool that Claude asks to call and returns the result. She manages the conversation history herself. If code ever needs an isolated place to run, she brings her own sandbox. For this project the first two duties are the control she asked for. A developer who would prefer to hand them off for a complex, long-running agent would use Claude Managed Agents instead.